Turning off the Jackson version check in the Anthropic Java SDK comes with a warning: correct operation of the SDK is no longer guaranteed. The step is meant for one situation, in which the SDK has thrown an exception over the version of Jackson, its JSON library, and the developer is sure that version is compatible (the SDK supports 2.13.4 or higher). On both `AnthropicOkHttpClient` and `AnthropicOkHttpClientAsync`, the check is disabled using `checkJacksonVersionCompatibility`.